**Decision Guide: Enterprise or Advanced Behavioral Monitoring?**

Anthropic's Zero Trust for AI agents guide says most organizations should aim for its Enterprise tier, and that Advanced is the baseline where the threat model includes sophisticated adversaries or regulation leaves little room for error. Three questions show what separates the tiers in behavioral monitoring and response.

**How should the baseline of normal agent behavior be maintained?** Foundation defines expected patterns manually, and Enterprise learns them automatically from normal operations. If gradual drift that might indicate slow poisoning attacks is a concern, Advanced addresses it with continuous refinement and drift detection: baselines are updated as behavior legitimately evolves, and both sudden anomalies and gradual divergence raise alerts.

**How subtle are the anomalies to be caught?** Enterprise applies statistical methods to identify unusual patterns, correlates anomalies across multiple metrics, and lets operators tune sensitivity to balance detection rate against false positives. Advanced deploys machine learning models trained on normal agent behavior and brings in context such as time of day, user activity and business cycles, aiming at subtle anomalies that threshold-based approaches miss.

**How far must containment reach?** Enterprise contains high-confidence threats automatically by terminating suspicious agent sessions and revoking credentials pending investigation. Advanced runs orchestrated playbooks with graduated escalation, using SOAR (security orchestration, automation and response) capabilities for automated investigation and response, matching the response to threat severity, and coordinating containment across multiple systems.